**Field notes on misleading signals during a rollout**

Three patterns in the deploy-rollout triage reference of Anthropic's On-Call Kit concern cases where the reading itself is faulty or absent. The incident numbers cited are fictional examples supplied with the kit.

**The lookup that reports something impossible.** A responder may be told, for instance, that "the merged fix isn't in the file." What matters is how that evidence was obtained. If it passed through a cache, a contents API or a search tool, the measuring instrument is the first suspect and the system the second: a cache can return a stale read, and some search tools skip files without warning after mis-detecting them as binary. Reads should be pinned to a commit SHA and the search re-run once detection quirks are ruled out. The example tally is 2× (INC-142, INC-155).

**The chart that goes flat after each deploy.** Here the deploy queue drains normally. When the metric emits one series per pod and a consumer takes the first series, that consumer is usually watching the last minutes of a dead pod. Aggregating across series at the query, with max or sum, corrects it, and indexing into the series list is ruled out. The tally is 1× (INC-149).

**The gate with nothing to read.** A ramp gate is the check that reads a metric before a rollout advances. If a rollout stalls between canary and full and the gate's metric stopped emitting, which is different from going red, the gate is usually failing closed on missing data and waiting for a signal that will never arrive. The options are to fix the signal or have a human explicitly decide the step, never treating "no data" as "healthy". The reference labels this row unverified, seen 1× (INC-158).